The infrastructure manager at a robotics company supported a mix of remote machines, some on Windows and some on older Linux builds. He didn't want new remote coding sessions to begin on machines where they would run without a sandbox, and his workaround was a hand-kept list of hosts to avoid.

Claude Desktop v6.28899.2 (2026-11-19) added a beta key for third-party deployments, `sshHostSandboxUnavailable`. Setting it to `refuse` stops new SSH sessions on all Windows hosts, and on other hosts where Claude Code's sandbox can't start.

Two limits mattered to him. Every Windows host is refused, so developers who connect to Windows machines lose new sessions there. The key also doesn't cover every case, and its help lists the cases it misses, which he needed to read before retiring his list.